"Write every instruction yourself" rules out three abilities for the end customers of a non-promptable Claude offering, one whose limits the product enforces. They may not alter the system prompt, they may not decide which tools Claude has, and they may not add "custom instructions." Making any of these optional doesn't create an exception: the guardrail applies even when the ability is offered only as an option.